sec-default in Claude Code keeps a person's mod away from settings files: a person's, a project's, the local one, and `keybindings.json`, which is held as the user file is. The mod may not write one by `$.fs.write` or by its own Write or Edit. It may not remove, move or replace one, a folder that holds one, or any link while one is reached by a link. It may not run a process, command or script call that names one. The exceptions are an allowed command under way and the user file under `allowModsToWriteUserSettings`.